A logistics company runs a service that plans how pallets are loaded onto trucks. On Claude Haiku 4.5, each request set aside a fixed number of tokens for the model to reason with. After the developer pointed the service at Claude Haiku 5.5, those requests started failing.

That fixed allowance is manual extended thinking, configured in the Claude API with `budget_tokens`. Claude Haiku 5.5 returns an error for manual extended thinking, which makes it a breaking change from Claude Haiku 4.5. The fix is to take `budget_tokens` out and use adaptive thinking in its place. With adaptive thinking, Claude Haiku 5.5 determines when and how much to think, and the feature is on by default. If the team still wants a way to balance answer quality against speed and cost, it can set the optional `effort` parameter.